Just before a game studio's launch stream goes live, a moderator types "hello" into the fan Q&A bot and throws away the answer, because the first real viewer otherwise waits noticeably for a reply. The bot carries a long system prompt and several tool definitions.

Cache pre-warming replaces that ritual. It is part of prompt caching, which lets the Claude API resume from a stored prompt prefix. Before any viewer asks a question, the app sends a Messages API request with `max_tokens: 0` and a `cache_control` breakpoint, the marker that ends the cached prefix, on the system prompt or tool definitions. The API reads the prompt, writes the cache at the breakpoint and returns without generating output. This can reduce the cache-miss latency penalty on the first interaction and lower time-to-first-token (TTFT). A `max_tokens: 0` request that also sets `stream: true` is rejected with an `invalid_request_error`.